The log line `the work item carried no sessions token` comes from a Claude Managed Agents self-hosted worker, the SDK process that runs tools on your infrastructure. In Go the same error is `ErrSessionMemoryNoToken`. It accompanies a failed work item and means that the per-session `secret` didn't reach the worker. There are two possible causes: memory on self-hosted isn't enabled for your organization, or the script that spawns your sandbox didn't forward the secret.